Efficient script execution is one of the things that the Agent Skills architecture on Claude Platform makes possible. When Claude runs `validate_form.py`, a script bundled in a Skill's directory, the script's code never loads into the context window. Tokens are consumed only by what the script outputs, for example "Validation passed" or a specific error message. As a result, a bundled script is far more efficient than having Claude generate equivalent code during the task.